With the Claude Code CLI connected to VS Code, each prompt includes the editor selection and the active file's path, which matters when the open file is a sensitive one like `.env`. To leave out such a file specifically, add a `Read` deny rule for its path to your Claude Code permission rules. The exclusion is not guaranteed: Claude Code enforces the rule for the selected text and the open-file notice as a best effort.